**Opening a server file read-only in the MCP Inspector**

A session in which the MCP (Model Context Protocol) Inspector uses a file of servers without ever changing it comes with four properties. Nothing is written, seeded, or migrated. The web UI offers no editing. The path must be supplied, because no default exists. A missing file causes an error instead of being created. The `mcp-inspector` flag that opens such a session is `--config <path>`.